Claude Opus 5.6 and Claude Sonnet 5.6 come from different families but have matching token limits on the Claude API: a context window of 1M tokens and a max output of 128K tokens. Both are Active. Their aliases, `claude-opus-5-6` and `claude-sonnet-5-6`, are the only IDs listed for them, as neither has a separate full ID. The Python SDK can read the live limits from the Models API:

```python
m = client.models.retrieve("claude-opus-5-6")
m.max_input_tokens   # context window (int)
m.max_tokens         # max output tokens (int)
```